**Personal connectors in a Slack channel depend on Claude Opus 5**

Priya, a recruiter, asks `@Claude` in her team's Slack channel to do a task using a tool linked to her own claude.ai account. Her thread runs on a different model, so she is puzzled when the refusal mentions Claude Opus 5.

Claude Tag, which is Claude working inside Slack, can use a person's personal connectors in a channel for that person's own tasks, after they allow it. Personal connectors are the ones set up on an individual's claude.ai account. Tasks that use them need Claude Opus 5 turned on for the organization, whichever model the thread runs on, because Claude uses Claude Opus 5 for the checks it runs on those tasks.

The thread's model is therefore not the problem. Priya needs her organization's Claude admin to turn Claude Opus 5 back on.